**Values of `provenance` on local session messages**

`provenance` is usually `null`, which in a Claude Enterprise Compliance API local session transcript signals verified content captured by the Claude API. A non-null value is an object whose `type` is `content_unavailable`, `client_asserted` or `synthetic_marker`. Marker and client-asserted messages begin with a bracketed explanatory `text` block flagged `truncated: true`. Count such records as present but unavailable or unverified, not as missing, and accept types and reasons the client doesn't recognize.

```json
{
  "provenance": { "type": "synthetic_marker" },
  "content": [
    { "type": "text", "text": "[system prompt content not shown]", "truncated": true }
  ]
}
```